**Before and after: extending a contract reviewer's prompt for a high-stakes job**

This agent runs on Claude Managed Agents (beta) with dynamic workflows, meaning that it can write a workflow and start a run in which other agents process many items. Here is its first definition in the Python SDK (1.13.0 or later):

```python
agent = client.beta.agents.create(
    name="Contract Reviewer",
    model="claude-opus-5-6",
    system="You review contracts. When you're asked to review more than a few contracts, start a workflow run that reads them in parallel and combines the findings. Review one or two contracts yourself, without a run.",
    multiagent={"type": "multiagent_20261001", "workflows": {"type": "enabled"}},
)
```

That prompt settles when a run starts and asks for parallel reading plus a combined result, which buys speed and coverage. The owner now says that a missed clause would be costly. Because the agent writes its workflow from the system prompt, the change is made by appending lines to it:

```text
In a run, use one agent per contract. Then have a second agent review every contract, not only the flagged ones, and look for what the first one missed. Anything that fails review is redone and reviewed again.
One agent failing must not fail the run. List a contract whose agent failed as not covered.
```

The first addition is the second look. Reviewing every item is what raises quality, so it suits jobs where accuracy or completeness is stressed and jobs that are reviews, audits or research. It costs about one more agent per contract.

The second addition covers agent failure: the run should continue, and the reader of the findings can see which contracts went unexamined. Further lines in the same prompt could pass the date and time to every agent or set a time limit for the run.